The prefix check's 400 error appeared in an Anthropic test on Claude Opus 5.5 and Claude Fable 5.2 when two conditions met: the request edited the system prompt or `tools`, and it sent earlier thinking blocks back. Timing offered no escape. Requests were rejected even when they were the first to follow a compaction triggered at a token threshold, a point otherwise recommended for changes that invalidate the prompt cache.